**Which name prefixes an MCP tool?**

An MCP server in a Python Claude Agent SDK agent has an internal name, and it also has the dict key under which it appears in `mcp_servers={...}`. Only the dict key goes into tool names. An `allowed_tools` entry that does not match this key is the usual reason for "Error: Tool 'mcp__X__Y' not found", which reports a call to an unregistered tool. To correct the entry, rebuild it from the key following the pattern `mcp__{server_key}__{tool_name}`.